Members of a Team or Enterprise organization who want to know how much a skill gets used can check the skill's page in the Claude apps. Skills are the task-specific directories of instructions, scripts, and resources that Claude loads. For your personal runs, open the skill from your own list, where the page can display a figure named You. For usage across the organization, the page can display two figures named Adoption and Activity.